During code review, Amara spots that a colleague copied the line that lists a tunnel's certificates, renamed the method to fetch a single one, and left `tunnelID` as the second argument. It compiles, since both IDs are strings.

The argument is wrong. In the Anthropic Go SDK (anthropic-sdk-go), the beta methods `client.Beta.Tunnels.Certificates.Get` and `client.Beta.Tunnels.Certificates.Archive` take the certificate ID as their positional string. `Certificates.New` and `Certificates.List` are the ones that take `tunnelID` there. `Get` calls GET /v1/tunnels/{tunnel_id}/certificates/{certificate_id}, and `Archive` calls POST /v1/tunnels/{tunnel_id}/certificates/{certificate_id}/archive. Both return `*anthropic.BetaTunnelCertificate` and an error.

```go
// client is an existing SDK client
var getParams anthropic.BetaTunnelCertificateGetParams // fill in first
cert, err := client.Beta.Tunnels.Certificates.Get(ctx, certificateID, getParams)

var archiveParams anthropic.BetaTunnelCertificateArchiveParams // fill in first
archived, err := client.Beta.Tunnels.Certificates.Archive(ctx, certificateID, archiveParams)
```